**`from anthropic import EnvironmentWorker` is what I guessed for a self-hosted Claude Managed Agents poller in Python. Is that the right import, and how do the pieces fit together?**

The worker class is imported from `anthropic.lib.environments`, while the async client, `AsyncAnthropic`, comes from `anthropic`. For a worker that polls continuously (Managed Agents is in beta), open the client with your environment key as `auth_token`, construct `EnvironmentWorker` inside that block, and start polling with `worker.run()`:

```python
import asyncio
import os
from anthropic import AsyncAnthropic
from anthropic.lib.environments import EnvironmentWorker


async def main() -> None:
    environment_key = os.environ["ANTHROPIC_ENVIRONMENT_KEY"]
    environment_id = os.environ["ANTHROPIC_ENVIRONMENT_ID"]
    async with AsyncAnthropic(auth_token=environment_key) as client:
        worker = EnvironmentWorker(
            client,
            environment_id=environment_id,
            environment_key=environment_key,
            workdir="/workspace",
        )
        await worker.run()


asyncio.run(main())
```

Create `/workspace` before launching. This short version has no shutdown handling. To let the worker stop its in-flight work item and upload changed memory files on exit, run `worker.run()` as a task and cancel that task on SIGINT or SIGTERM.